A community manager wants to know how busy a Slack discussion became overnight. He needs a count of the messages and has no use for their text, and he is curious what Claude Code would have to read in order to answer.

Anthropic's changelog entry of November 12, 2026 uses this very case to illustrate Code Mode, an experimental opt-in in Claude Code in which Claude writes JavaScript that calls tools. In Anthropic's words: "Ask how many messages are in a Slack thread, and Claude gets back a number instead of the whole thread."

This works because the code Claude writes can call MCP tools and return only the part Claude needs to read. For the manager's question, that part is a single number. Code Mode is off by default, so he would need to enable it first.